To learn whether a newly connected Claude chat sync source draws on GitHub, Google Drive, Slack or another service, read the activity that the Claude Compliance API logs when the source is created. A sync source brings external content into Claude chats, and its backing service appears as a string such as `asana`, `gmail`, `google_calendar`, `salesforce`, `slack`, `outline`, `google_drive`, `github` or `mcp_resources`. That string is the `provider` field of the `claude_chat_sync_source_created` activity, which `GET /v1/compliance/activities` returns.